Streaming refusal support is marked stable on every platform in this list: the Claude API, Amazon Bedrock, Amazon Bedrock (bedrock-runtime), Claude Platform on AWS, Claude Models on Google Cloud (Anthropic managed), Claude Models on Google Cloud (Google managed) and Microsoft Foundry. A streaming refusal is the ending that a stream gets when a safety classifier stops Claude's response. The Messages API has it on all of these platforms. Managed Agents has it in beta, on the Claude API and Claude Platform on AWS.